Marking a case as failed because the scoring code broke on a lengthy answer blames the model for a fault in the eval. In a Claude Platform eval, the scoring code has to process the longest response a model could return without cutting it short, timing out or crashing. Should a crash happen anyway, the case is kept apart from model failures and logged as `status: error`.